A session thread is created by the server for every agent in a Claude Managed Agents (beta) workflow run, at the point when the workflow (the agent-written program being executed) needs it. All of these threads operate in the session's sandbox, so they work with one set of files. If the session mounts a memory store, its files are in that set. Conversation history is the part that isn't shared: each thread holds its own.